A handler that executes every custom tool request from a Claude Managed Agents session as soon as it arrives skips a required check. Some requests need confirmation before execution, and some must be left alone entirely, with no execution and no result sent back. The `agent.custom_tool_use` event states which case applies in its `evaluated_permission` field: `ask` marks a call to confirm before running the tool, and `deny` marks one never to run or answer.